Bench researchers, computational scientists and clinical scientists in the life sciences all fall within the intended audience of one Claude Academy course, whether or not they have worked with AI before. Prior AI experience is not needed to take it. Working life scientists who want training designed for them should look for AI Fluency for Scientists, which is offered in beta.